"Review security" is stage two of the four that Claude Academy sets out for moving an organization to unified Claude, where chat and Cowork come together in one experience. The stage consists of two actions: sending the guide to the organization's reviewer and agreeing a decision date. It follows "Understand the change" and precedes "Set up and pilot."